**Why the first reply sometimes takes longer**

Tomás runs a small bike shop. After he turned up a setting in Claude Cowork, his inventory analysis took noticeably longer to appear, and he wondered whether something had broken.

The delay comes from the effort setting, which controls how thoroughly Claude works before it answers. At higher effort, Claude spends longer thinking, calls more tools and checks more of what it produced. It may attempt one approach, inspect its own output and redo the parts that failed, all before Tomás sees the first reply.

Turning effort down reverses this. Claude makes a faster, more direct pass with shorter thinking and fewer checks, and the answer arrives sooner. Tomás can leave effort high for the inventory analysis, where he wants the checking, and reduce it when speed matters more to him.